When a scanner flags classified material in a prompt, the Claude Enterprise organization's AI security server has one enforcement option: deny the request. Cutting out the flagged passage or rewording it is not supported, since a verdict either allows or denies. The scanner works on the transcript that the server forwards to it, and material that exists only in an image, a screenshot of a document for instance, isn't examined by prompt checks. This arrangement is the data loss prevention (DLP) use case of Inference hooks.